Priya runs sales operations at a mid-sized logistics company. Her account managers copy details from Salesforce into Claude Desktop by hand whenever they want help with a customer, and she wants Claude to reach those records directly.

Two pieces cover this: the Salesforce plugin and Salesforce's hosted MCP server. Used together, they let Claude in Claude Desktop work with the organization's Salesforce records. The plugin is distributed through a plugin marketplace, and that marketplace is one of the preconfigured ones Claude Desktop offers.

An administrator does the Claude Desktop side of the setup. One route is the Enterprise Admin Console, reached through claude.ai → **Organization settings**, on the pages under **Desktop 3P**. The other is managed configuration, delivered through MDM or a bootstrap server. Priya asks her IT team which of the two routes they use.